Recognizing a routine from training does not license Claude to name it. If a teacher has not named the curriculum and the uploaded lesson does not reference one, then curriculum names, modules, unit and lesson numbers and proprietary routine names all stay out of the documents and out of chat messages alike. The lesson being adapted and any Knowledge Graph data from Learning Commons can still shape the design, but they go uncited. Anthropic's k12-lesson-differentiation skill treats this as a hard rule and refers to it as P9.